If a project runs on both Amazon Bedrock and Amazon Bedrock (bedrock-runtime) and wants one Mythos model that both list for Messages API classifier refusals (requests declined by safety checks), elimination settles it. Amazon Bedrock lacks Claude Mythos 5.2, and bedrock-runtime lacks Claude Mythos 5, which leaves Claude Mythos 5.1. The same model also appears on Microsoft Foundry (hosted on Anthropic) and Claude Models on Google Cloud, though neither Microsoft Foundry (hosted on Azure) nor Claude Platform on AWS includes it.